# API Notes: The pdf-lib Calls in the Research Agent's PDF Skill

The pdf skill reference in the claude-agent-sdk-demos research agent shows two workflows for the JavaScript library pdf-lib: editing an existing PDF and building a new one. Their calls fall into five stages.

**Getting a document**
- `await PDFDocument.load(existingPdfBytes)` opens an existing PDF whose bytes were read with `fs.readFileSync`.
- `await PDFDocument.create()` starts an empty one. That example imports `{ PDFDocument, rgb, StandardFonts }` from `'pdf-lib'`.

**Embedding fonts**
- `await pdfDoc.embedFont(StandardFonts.Helvetica)` embeds the regular face, and `StandardFonts.HelveticaBold` supplies the bold one.

**Working with pages**
- `pdfDoc.getPageCount()` reports how many pages a loaded file has.
- `pdfDoc.addPage([600, 400])` appends a page in the editing example, while `pdfDoc.addPage([595, 842])` adds an A4 page in the creation example.
- `page.getSize()` returns the page's `width` and `height`.

**Drawing**
- The simplest `drawText` call takes the text plus `x`, `y` and `size`. A styled call also passes `font` and a `color` made with `rgb`, such as `rgb(0.2, 0.2, 0.8)`.
- `page.drawRectangle` takes `x`, `y`, `width`, `height` and `color`, and the example uses it for a header background.
- Content near the top is positioned by subtracting from the page height, as in `y: height - 50`.
- Table-like content comes from nested loops over rows and cells. The x position rises after each cell (`xPos += 120`), and the y position falls after each row (`yPos -= 25`).

**Saving**
- Both workflows finish with `await pdfDoc.save()`, which returns the PDF's bytes, followed by `fs.writeFileSync`. The editing example writes `modified.pdf`, and the creation example writes `created.pdf`.